`anthropic-version: 2026-10-21` is one of three headers in this signed cURL request to Claude in Amazon Bedrock (`bedrock-mantle`) in `us-east-1`. The others are `content-type` and `x-amz-security-token`, which carries the AWS session token.

```bash
curl https://bedrock-mantle.us-east-1.api.aws/anthropic/v1/messages \
  --aws-sigv4 "aws:amz:us-east-1:bedrock-mantle" \
  -u "$AWS_ACCESS_KEY_ID:$AWS_SECRET_ACCESS_KEY" \
  -H "x-amz-security-token: $AWS_SESSION_TOKEN" \
  -H "content-type: application/json" \
  -H "anthropic-version: 2026-10-21" \
  -d '{
    "model": "anthropic.claude-opus-5-5",
    "max_tokens": 1024,
    "messages": [
      {"role": "user", "content": "Hello, Claude"}
    ]
  }'
```

The `--aws-sigv4` and `-u` options sign the request with AWS credentials, and `-d` supplies a body in the Claude API's shape.